Passing the verification test of a Claude Enterprise MCP tunnel requires a log line that is both current and successful. Current means the `request completed` line in the log of `mcp-proxy`, the stack's proxy, dates from the moment the member's test request was made. Successful means the MCP server's response, shown in that line's `status` field, is one of two accepted values: `200` or `202`.